**Q: I want to group models by family in Terraform. I can just parse "opus" or "sonnet" out of the model ID, can't I?**

No, you should not infer the family from `id`. The Anthropic Terraform provider's `anthropic_models` data source gives each item a dedicated `line` attribute, which names the model line. Claude Opus 4.5 and Claude Opus 4.6, for example, both have the line `opus`. The available values are "haiku", "sonnet", "opus", "fable" and "mythos", and more lines may be added.

Grouping logic needs to handle two cases. `line` is `null` when a model belongs to no line, and in that case a guess from the `id` is not a substitute. A value outside the five listed may also appear later.